MCP event subscriptions in Claude Code are an opt-in beta, so a user has to turn the feature on in order to try it. The beta is offered on three plans: Pro, Max and Ultra. It lets Claude Code subscribe to events from Model Context Protocol (MCP) servers that offer them, and the Claude changelog announced it on December 15, 2026.